# Practice questions: reading capability flags in the Claude Models API

The Models API reports a `capabilities` object for each available Claude model. These questions cover flags that are easy to misread.

**1. A request to Claude Sonnet 5.5 sets `thinking: {type: "disabled"}` to turn thinking off. What happens?**

It returns a 400 error. Claude Sonnet 5.5 reports `thinking.types.disabled.supported` as `false`. The model does accept `thinking: {type: "between_tools"}`, the setting that turns off up-front thinking, and reports `thinking.types.between_tools.supported` as `true`.

**2. Claude Haiku 4.5 reports `server_tools.code_execution.supported` as `true`. Can code that it runs in the code execution tool call the request's other tools?**

No. That ability, used in programmatic tool calling, has its own check in the top-level `code_execution` capability, and Claude Haiku 4.5 reports `code_execution.supported` as `false`. The flag under `server_tools` only establishes that the model accepts some version of the code execution tool.

**3. A developer wants to answer a slow tool call at once and supply the result later. Which flag applies?**

The feature is async tools, and the flag is `async_tools.supported`.

**4. That flag is `false` for the chosen model. Which request contents cause an error?**

Two things trigger a 400 error: including the `wait_20261101` tool, or sending a `tool_result` block with `status: "running"`. A request needs only one of them to fail.

**5. Can one thinking flag be predicted from the other?**

Each needs its own check. Claude Sonnet 5.5 shows that `disabled` and `between_tools` can hold opposite values on the same model.